Two kinds of difference come into play when an app switches to a newer Claude model: breaking changes and shifts in behavior. A developer who retunes prompts against an eval for the new model needs proposed changes that take both kinds into account. `/claude-api hillclimb`, the flow that iterates on a Claude-powered app against a fixed eval, treats this situation as a model migration and pairs its usual steps with migration guidance for that reason.